**Code intelligence for Swift projects in Claude Code**

Code intelligence for a Swift project reaches Claude Code through the Swift language server, which is called SourceKit-LSP. Anthropic offers that server for Claude Code as a plugin named swift-lsp. The plugin lives in the GitHub repository `anthropics/claude-plugins-official`, home of Anthropic's own plugins and of the `claude-plugins-official` marketplace for Claude Code. Within that repository it is found under `/plugins`, the folder for plugins developed and maintained by Anthropic, rather than under `/external_plugins`.